Testing every possible pairing of latency changes on a Claude API workload sounds thorough, but no real eval can be run that many times at an affordable price. The way around this is to give up the full cross of levers (the changes that can affect latency) and work through ordered stages, taking one workload at a time. That staged, per-workload procedure is known as a measured latency search.